Willow's integration with the Claude Compliance API extends Willow's agent governance to Claude usage. That governance consists of an identity for every AI agent, permissioned access to tools and skills, and a full audit trail. With the integration in place, security teams can see and control agent activity across the organization. In a Claude Enterprise organization, only the Primary Owner can enable the Compliance API, which has to happen before Willow can be connected.